**I assumed Claude for Outlook reads any attachment straight from the email. Does that include PDFs?**

Not currently. Inline reading in Claude for Outlook covers `.docx` and `.xlsx` attachments on the email you have open: Claude reads them without you opening the files, so "Summarize the attached memo" works for a Word document and "What's in the spreadsheet on this email?" works for an Excel workbook.

PDF attachments take an extra step because they are not read inline. Save the PDF from the email, then upload it through the add-in's sidebar so that Claude can work with it.